**The shape of a TRES Finance rollup rule**

A TRES Finance rollup rule, which consolidates repetitive sub-transactions into one entry per interval, is keyed on four dimensions: internalAccount (the wallet), the asset key, the platform, and balanceFactor (the direction). Taken together, these four define exactly which sub-transactions the rule claims. Optional discriminating filters can narrow the match further: fees, methodIds, subtxType, amount bounds and counterparties. The tres-rollup-rules skill requires every rule it discovers and proposes to map onto this shape.